The teaser skill in the Investment Banking plugin of Anthropic's anthropics/financial-services repository defines a sell-side teaser, an anonymous summary of a company for prospective buyers, as one professionally formatted page. That page has five parts. In order, they are the header, the company description, the investment highlights, the financial summary and the transaction overview.